Passing tests only prove equivalence if they would catch a real change in behavior. To check that, the code-modernization plugin instructs Claude to sabotage its own modernized module briefly: one small but meaningful edit, for example a flipped comparison, a threshold moved by one or a different rounding mode. One or more tests should turn red, after which the edit is undone. A result of no failures means the tests are too weak and need strengthening first. The `modernize-transform` command calls this check a canary and has it logged in the notes as `Canary: <the change> → <N> tests failed`.